`--google-cloud-project` and `--google-cloud-workspace-id` are the flags that set up the Anthropic CLI (`ant`) for Claude Models on Google Cloud (Anthropic managed). The same two values can come from the environment as `ANTHROPIC_GOOGLE_CLOUD_PROJECT` and `ANTHROPIC_GOOGLE_CLOUD_WORKSPACE_ID`. The browser sign-in, `ant auth login`, doesn't apply to this platform. Other credentials can outrank these settings; `ANTHROPIC_API_KEY`, for one, comes earlier in the CLI's credential order.